**Passing a date picker's text straight through**

A help-desk tool lets staff choose a start date and hands the displayed text, such as `03/01/2024`, to the Claude Compliance API as `created_at.gte`. A `created_at.*` or `updated_at.*` value that cannot be parsed as a date or timestamp returns a 400 `invalid_request_error`, with a message like this one:

```text
created_at.gte: Input should be a valid datetime or date, invalid character in year
```

The tool should convert the selection to RFC 3339 format with an explicit UTC offset, for example `2024-03-01T00:00:00Z` or `2024-03-01T00:00:00+00:00`.

The offset is not decoration. The list of local sessions, which run on users' machines, rejects a timestamp without one and returns `created_at.gte: Input should have timezone info`. A working request looks like this:

```text
GET /v1/compliance/apps/sessions/local?created_at.gte=2024-03-01T00:00:00Z
```